**Revoking an allow rule in place with the Claude Tag Python SDK**

When access granted by a Bundle's allow entry has to end, the existing entry can become a block entry that matches every request to the same hosts. A switch between allow and block must send `ports`, `methods`, and `path_patterns`, and passing `None` for each counts as sending them:

```python
import anthropic

anthropic.Anthropic().beta.organization.claude_tag.bundles.domains.update(
    "apr_01Tk7mWb4XcQ9dF2yLs8Vn3e",
    bundle_id="capp_011CZkZjLP1cWxj5EtMmdgbq",
    match={"ports": None, "methods": None, "path_patterns": None},
    action={"type": "block"},
)
```

This is the `domains.update` method of the Claude Tag API, which is in beta and limited to Claude Enterprise organizations.